Claude Code was described by a senior developer in Anthropic's case study on Medgate, a telemedicine provider that piloted the tool with the consultancy OWT. The developer, who is not named, said: "Claude Code understands our healthcare domain complexity. It generates compliant code, handles medical data validation, and even suggests appropriate error handling for patient-critical scenarios."